Omar administers a workspace shared by several teams that build Claude agents. He wants one place that says which geographies those agents may use for model processing and which one applies when a developer chooses nothing, and he has been tracking it in a spreadsheet.

That policy already has a home on the Admin API, in the workspace's `data_residency` block. It holds two fields. `allowed_inference_geos` is either a list of geographies or the literal `"unrestricted"`. `default_inference_geo` is the geography used for model requests from agents that set none.

Claude Managed Agents (beta header `managed-agents-2026-04-01`) validates each agent's `model.inference_geo` pin against this block. Omar should be careful when editing it: narrowing the allowed list blocks disallowed agents even mid-session, and changing the default reaches running sessions of unpinned agents.